**Q: What are the steps when the Lead Follow-Up for GoHighLevel plugin writes to a lead? One at a time only?**

It is not limited to one. The `write-follow-ups` skill in MakeBox's Lead Follow-Up for GoHighLevel plugin writes one message or many, to leads or to customers, as an SMS or an email. The order of work is stated in the skill's description. It writes the reply or follow-up and shows it to you for approval. After that, it sends the message from GoHighLevel and checks delivery. Approval comes before sending.